**Q: I'm fairly new to coding agents. I assumed CodeRabbit dealt with agents building the wrong thing by catching it after the code was written. Is that what it built on Claude?**

No, the orchestration layer that CodeRabbit built on Claude acts before the code is written. The problem it targets is misalignment, meaning a gap between what the developer intended and what the agent produced. CodeRabbit's answer was to move the hard decisions upstream, to an earlier point in the work. The layer takes vague requirements and turns them into structured, reviewable plans, and this happens before coding agents start executing. David Loker, CodeRabbit's VP of AI, shows how the system works in the claude.com webinar "Plan First, Ship Faster: How CodeRabbit Built Agent Orchestration on Claude."